A fisheries research group has an agent digest 400 observer trip reports, and a scientist asks for a box to type corrections to whichever helper is reading her region. Claude Managed Agents (beta) supports watching those helpers but not steering them.

When the agent starts a dynamic workflow run, which suits work with many pieces, the server creates session threads as the workflow needs them. A thread is a context-isolated event stream with its own conversation history. A run's threads have the ordinary `type`, `session_thread`, so the app can list them, read them and stream each one like any child thread. That covers a read-only view for the scientist.

The correction box can't target a helper: a run's thread takes no input and can't be interrupted by its ID. If the work must halt, the app asks the agent to stop the run, which is how a run's threads get stopped.